The manual option for authenticating an MCP tunnel stack on Claude Platform (research preview) relies on static credentials that you provide. There are two of them: the tunnel token, taken from the Claude Console, and a server certificate signed by a certificate authority (CA) that you register in the Console. It is the alternative to programmatic access, the recommended method, which uses Workload Identity Federation.